τ-bench is an open-source benchmark from Sierra that tests agentic tool use. In each task, an agent holds a multi-turn conversation with a simulated user and calls domain tools, for example to look up reservations, change flights or issue refunds. Scoring is pass/fail and depends on whether the final state of the database matches the goal. Anthropic's Picking the Right Model workshop offers it as the eval for attendees who have none of their own.